`anthropic.NewClient()`, called with no arguments in the Anthropic Go SDK, builds a client that resolves its credentials from the environment. It can use `ANTHROPIC_API_KEY`, or `ANTHROPIC_AUTH_TOKEN`, or a profile created by the CLI command `ant auth login`. This is the default form and the preferred one for local development, where a key should not be hardcoded. The resulting client makes Claude Managed Agents calls such as `client.Beta.Agents.New`.

```go
client := anthropic.NewClient()
```